# What a minimal `cma-values.yaml` leaves out

A short values file for the sandboxes chart of self-hosted Claude Managed Agents on GKE might hold only `platform: gke`, `image.registry`, `egress.mode: publicInternet`, and the `egress.cmaServer` block. That block opens the path to your servers, which are the pods in namespace `cma-server` labeled `anthropic.com/role: server`, on port `8400`. Four more entries deserve a look before you install.

**`release`.** Copy this line from `cma-server-values.yaml`. The sandboxes chart refuses `helm upgrade` when it is absent.

**`egress.clusterCIDRs`.** The chart blocks four private ranges by itself: `10.0.0.0/8`, `172.16.0.0/12`, `192.168.0.0/16`, and `100.64.0.0/10`. The cluster's API endpoint usually has a public address, so list it here to keep sandboxes away from it. Do the same for any pod, service, or node range that falls outside the four.

**`gke.dns`.** Two DNS setups need a line. Cloud DNS for GKE, which Autopilot clusters use, takes `gke: {dns: cloudDns}`. NodeLocal DNSCache takes `gke: {dns: nodeLocalCache, kubeDnsUpstreamIP: <address>}`, and this command prints the address:

```bash
kubectl -n kube-system get svc kube-dns-upstream -o jsonpath='{.spec.clusterIP}'
```

**`image.pullPolicy`.** With the default, sandboxes can't start during a registry outage. `IfNotPresent` lets them use images that are already on the nodes. The cost is that a tag must never be reused, because nodes would go on running the old image.

With those settled, install into the namespace `cma` from the top directory of the release archive:

```bash
helm install cma kubernetes/chart --namespace cma -f cma-values.yaml --wait
```

Remember that `publicInternet` lets sandbox code send any data it can read to the public internet.